**Pull request colors in agent view**

The pull request number on a row in Claude Code's agent view (`claude agents`, research preview) is colored by status for GitHub pull requests:

| Color | Status |
| :- | :- |
| Yellow | Waiting on checks or review, or checks failed |
| Green | Checks passed and no review is blocking |
| Purple | Merged |
| Grey | Draft or closed |

For a background session whose task ends in a pull request, this label is where to check the result. Review and merge once the number is green.